Switching `ant` CLI profiles, or setting `ANTHROPIC_PROFILE`, sometimes appears to change nothing about the credential that Terraform uses. With the beta `anthropics/anthropic` provider on the Claude API, the exported environment variables are worth inspecting in that case. Unless the `provider "anthropic"` block sets `profile`, a key or token found there takes precedence over every profile, and the provider gives no notice of it. The two variables with that effect are `ANTHROPIC_API_KEY` and `ANTHROPIC_AUTH_TOKEN`.